Agent Skills, reusable packages of instructions and resources for Claude, have stable availability on the Claude API, Claude Platform on AWS, Claude Models on Google Cloud (Anthropic managed) and Microsoft Foundry. The Foundry entry comes with limits. It applies only to deployments hosted on Anthropic, and the skill version download endpoint is not supported there:

```
GET /v1/skills/{skill_id}/versions/{version}/content
```